When a user has signed in to Google again from Claude Desktop on 3P and still can't connect, the next question goes to the organization's Google administrator: does a Context-Aware Access rule block the OAuth client? This sequence covers users of in-app Google sign-in, the browser-based method, with Claude Models on Google Cloud (Anthropic managed), which is Anthropic's Claude API billed through Google Cloud. A fresh sign-in followed by that question is the response to an expired session or an HTTP 401 error under this sign-in method.